Claude Code's OpenTelemetry metrics and events report usage and estimated cost, broken down by skill, plugin, agent and MCP server. They can be sent over OpenTelemetry Protocol (OTLP) to tools an organization already runs, such as Google Cloud Monitoring. Two routes are available: an OpenTelemetry collector, or a relay through the self-hosted Claude apps gateway, which centralizes OpenTelemetry configuration.